The LSEG and S&P Global plugins are partner-built plugins included in the financial services plugin repository, `https://github.com/anthropics/financial-services`. They bring the financial data and analytics of those two companies directly into Cowork, a mode of the Claude Desktop app. In the repository they sit alongside the financial analysis core plugin and the investment banking, equity research, and private equity add-ons.